**`enabled_events` updates overwrite the list**

`enabled_events`, when sent with at least one entry in an update to an organization webhook endpoint (Claude API, beta), becomes the endpoint's entire set of event types. Anthropic doesn't merge it with what was there. After an update with the following body, the endpoint receives `external_storage.failed` and no other type, whatever it was subscribed to earlier:

```json
{"enabled_events": ["external_storage.failed"]}
```